`s3:GetObjectVersion` and `s3:ListBucketVersions` let your users see earlier versions of transcripts and review files in a Claude Enterprise Frontier Safeguards (EFS) S3 bucket. They add to the basic read set and carry the same limits: `s3:GetObject` under `transcripts/` and the review folders, `s3:ListBucket` limited to those folders by an `s3:prefix` condition, and `kms:Decrypt` on the key. All of these go in the users' own IAM policies, with no change to anything Terraform created. Allow no S3 access to other folders, because the same key encrypts retained data.